**Q: We're an eligible platform about to offer zero data retention on Claude's Covered Models. My cofounder says we need two separate Anthropic organizations, one ZDR and one not. Is that right?**

Separate organizations aren't required. Under Legacy ZDR (zero data retention), you split traffic into three workspaces in the Claude Console, and all three can be in the same organization:

- **Eligible customers:** requests you make for customers you confirmed are eligible for ZDR.
- **All other customers:** requests you make for every other customer on Covered Models, with 30-day data retention.
- **Internal:** your own company's usage, such as development, testing, and evals.

So the split is three ways, not two, since your own usage gets a workspace too. This setup doesn't cover Enterprise Frontier Safeguards (EFS).